A landscaping company owner, planning her year-end calendar, noticed a warning tag on the bookkeeping connection she uses inside Claude and wanted to know how long she had before it went away.

The Claude marketplace lists that plugin as "[Retiring] Intuit QuickBooks", and its listing gives two separate dates. On Dec 22, 2026, the connector leaves the directory, the catalog where it is listed. It stops working later, in January 2027; the listing names the month but no specific day.

The two dates mark different events: the first is removal from the directory, and the second is the end of service. She wrote both on her calendar, Dec 22, 2026 for the delisting and January 2027 for the shutdown, and scheduled her switch to a replacement connector ahead of them.